Refresh tokens and form-based starts are two adjustments to Step 1 of Sign in with Claude (Claude Platform, beta), the step that sends a user to Claude to sign in. Ask for a refresh token if you will need a new ID token later. Start from a form, not a link, if the user is already logged in to your product and is adding Claude as a login. A pushed authorization request, which keeps the URL's values out of the browser, is the third case that changes this step.